`clear_tool_results_above_tokens` is a setting of `merchant_agent_runtime`, the package that runs the merchant agent of Anthropic's `commerce-agents` repository on the Messages API. When it is set, each turn-loop call also asks the API to clear old tool results from the API's copy of a long conversation, using server-side context editing. The stored `messages` list is untouched by this clearing. The analysis delegate, which runs behind the `run_analysis` tool, has a short conversation that never carries the request.